**Making the latest session easy to find later (Python Agent SDK)**

To spot a session again among many, give it a descriptive title such as "Refactor auth module". With the Python Agent SDK, fetch the project's newest session, confirm that one exists, and call `rename_session()` with its ID. Later metadata reads show the chosen text in the `custom_title` property of `SDKSessionInfo`, as the second `list_sessions()` call here demonstrates.

```python
from claude_agent_sdk import list_sessions, rename_session

sessions = list_sessions(directory="/path/to/project", limit=1)
if sessions:
    rename_session(sessions[0].session_id, "Refactor auth module")

for session in list_sessions(directory="/path/to/project"):
    print(session.custom_title)
```